Priya has spent the afternoon tightening the login code for a small web shop. The work is done, but she dreads writing the summary that reviewers need before they merge it.

Claude Code can create the pull request for her. The quickest route is a single request: "create a pr for my changes". If she wants more control, she can guide Claude through three prompts:

```text
summarize the changes I've made to the authentication module
```

```text
create a pr
```

```text
enhance the PR description with more context about the security improvements
```

The first prompt produces a summary, the second generates the pull request, and the third refines its description. Priya should review the generated PR herself before submitting it, and she should ask Claude to highlight potential risks or considerations.